**Q: I run scheduling at a home-care agency and came across Zingage. How does it use Claude?**

Zingage is an AI agent platform built for 24/7 automated operations at home-care agencies. Anthropic's *The Founder's Playbook: Building an AI-Native Startup* describes two uses of Claude there. First, Zingage uses Claude's structured tool calling, the mechanism by which a model invokes outside systems, to orchestrate across an EMR (electronic medical record system) and multiple communication channels while safeguarding PHI (protected health information). Second, it uses Claude's contextual reasoning to build agents that, in the playbook's description, can give nuanced, patient-tailored outcomes rather than pattern-matching to the most common response.